The `debug-model` command in Anthropic's anthropics/financial-services repository (Claude for Financial Services) asks Claude for an audit of a financial model that includes the full model-integrity checks. Four are named: balance sheet (BS) balance, cash tie-out, roll-forwards and model-type-specific bugs. The command, which belongs to the financial-analysis plugin, words the requirement this way:

```
including the full model-integrity checks (BS balance, cash tie-out, roll-forwards, model-type-specific bugs)
```